Why might Claude Fable 5 gather extensive context and weigh things at length for a simple chore? On routine work, that excess can come from running at higher effort, the setting that primarily controls the intelligence, latency and cost trade-off. Those higher levels are also where excellent verification, sophisticated reasoning and the most rigorous results often appear, so the benefit and the drawback trace back to one control.